**Q: We have Slack hooked up, and I'd hate for my cash numbers to land in front of the whole team by surprise. Am I right that the business-pulse skill won't have Claude post there unless I say so?**

Yes. The business-pulse skill in Anthropic's small-business plugin permits a Slack write only after the owner gives a specific "yes + channel name," and it tells Claude never to assume. At the end of the pulse (the skill's business briefing), Claude is to ask something like "Want me to post this to Slack? If so, which channel?" Slack posts go to channels other people can see, so auto-posting could embarrass the owner or spam a team. In the skill's bad example, Claude announces "I've posted this to #general." without being asked, and the whole team then has the financial data.